Most stops on the primary thread leave the agent's scripts untouched by your next message, and at the budget that message gets a 400 error. In Claude Managed Agents (beta) with async tools, one stop differs: a message sent before the thread idles ends scripts, except those waiting only on you. The same failure can strike any thread while the server is starting to run it again, such as just after you reply or answer a call, where that message rule doesn't apply. This stop is an `exhausted` error (a `session.error` whose `retry_status` type is `exhausted`) from outside a model request.